**The `slws_` prefix in Slack workspace settings levels**

The prefix `slws_` marks a workspace's identifier where the Anthropic Terraform provider names a Slack workspace as the level a setting comes from. It differs from the `T` prefix of Slack's own workspace identifier, such as `T0123ABCD`. For the `enabled` and `environment_id` settings, the `slws_` value is exposed as a string that Terraform users can read but not configure. The resource is `anthropic_beta_claude_tag_slack_workspace`, the attribute is `slack_workspace_id`, and it lives in both blocks below:

```text
sources.enabled.slack_workspace
sources.environment_id.slack_workspace
```